Opening a new job in a landscape-architecture firm's project tracker should also set up a lasting, clearly labeled home for whatever the design agent learns about that site. The developer is deciding what the "New job" form must collect for this step.

The matching call in Claude Managed Agents (beta) is CreateMemoryStore. It creates a memory store, workspace-scoped memory that survives across sessions, and its fields are `name`, `description` and `metadata`:

```
POST /v1/memory_stores
anthropic-beta: agent-memory-2026-07-22

{"name": "Riverside courtyard", "description": "Soil, planting and client preferences for this site"}
```

The tracker's own job reference can go in `metadata`, the third field. The notes themselves are separate documents called memories, created inside the store at a `path` with CreateMemory. Raw HTTP requests also need an `anthropic-version` header and an API key; adding `managed-agents-2026-04-01` next to the memory header returns a 400.